**Questions and answers about Control Chrome**

**Where is Control Chrome found, and which browser does it work with?**
It appears as an extension in the Claude plugin marketplace, and the browser it lets Claude interact with is Google Chrome.

**How does the extension reach the browser?**
Control Chrome goes through Chrome's AppleScript API, the programming interface that it uses to control the browser programmatically.

**How many tools does Claude get from it?**
There are ten tools, which are the named operations Claude can use. In the order the marketplace listing gives them, they are:

1. `open_url`
2. `get_current_tab`
3. `list_tabs`
4. `close_tab`
5. `switch_to_tab`
6. `reload_tab`
7. `go_back`
8. `go_forward`
9. `execute_javascript`
10. `get_page_content`

**Do AppleScript and JavaScript play the same role?**
The two names appear in different places. AppleScript names the Chrome API through which the extension controls the browser. JavaScript appears in the name of a single tool, `execute_javascript`, the ninth in the list.

**What are these tools meant to cover?**
The extension's description names four capabilities, which are tab management, navigation, page content reading and browser automation. Its tagline names three things under Claude's control: Google Chrome's browser tabs, its windows and its navigation.